**Auditing 300 repositories**

Checking outdated dependencies across 300 code repositories takes a platform team's single agent far too long, because it opens them one after another.

In Claude Managed Agents (beta), dynamic workflows suit most work that needs more than one agent: jobs with many pieces, parallel jobs, and long tasks that should finish sooner. Audits, migrations, deep research and cross-checking are typical. The agent writes a program that runs many agents and combines their results in a background workflow run.

Workflows are on by default with this setting, whose type Amazon Bedrock does not offer:

```json
{
  "multiagent": { "type": "multiagent_20261001" }
}
```

The agent chooses when to start a run, so its system prompt should say when, for example: "Use a workflow run for audits covering many repositories." Every agent in a run uses tokens, so set a session budget as well.